**When to migrate Claude Desktop gateway sign-in to the newer identity provider keys**

A fleet with any Claude Desktop install older than 2.7032.0 should keep its existing gateway OpenID Connect sign-in configuration. Those settings still function, and the deprecation announced with v2.7032.0 on 2026-09-22 carried no end date. Once all desktops have reached 2.7032.0 or later, the current form is `inferenceCredentialKind: "external-idp"` with `inferenceIdpOidc` and `inferenceIdpAuthFlow`. These replace, in order, `inferenceCredentialKind: "interactive"` when paired with `inferenceGatewayOidc` (which updated desktops already treat as `"external-idp"`), the `inferenceGatewayOidc` object itself, and `inferenceGatewayOidcAuthFlow`.